A bioinformatics trainee is proud that many labs have adopted his pipeline, while his PI (principal investigator) keeps asking what it has taught them about biology. Neither has said aloud how the work should be judged. The Optimization Function Selection skill in Anthropic's bio-research plugin flags two warning signs that match this situation: a researcher and PI who hold different evaluation frameworks but haven't discussed it, and the use of basic science metrics for a tool, or vice versa. In the skill, basic science is scored on how much was learned and how general the subject is, while technology is scored on how widely used and how critical it is. The trainee can raise the gap with the skill's line "I see this as [framework], scoring [X] on [axis 1] and [Y] on [axis 2]."